**`auto:N` syntax**

`auto:N` is a syntax added in Claude Code 2.1.9 for configuring the auto-enable threshold of MCP tool search. N is a percentage of the context window, from 0 to 100. MCP tool search is the mechanism, on by default since 2.1.7, that defers MCP tool descriptions and discovers them via the MCPSearch tool instead of loading them upfront.

```text
auto:N
```